Confirmation before a write is how a user stays in control when Claude is working in their crypto accounting data through the Breezing connector. Breezing's Claude marketplace listing makes the claim in these words: "Every tool that changes data is flagged, so Claude asks you to confirm before it writes." The flag therefore covers all of the connector's data-changing tools, by Breezing's account.